**Restart provisioning after a Claude SCIM mapping change**

Restart provisioning is the control on the Provisioning overview page in Microsoft Entra ID that triggers a full restart of the provisioning cycle. It is required after changing the Claude SCIM attribute mapping, because an incremental sync won't update emails. Click it, wait for the sync to complete, and verify in the provisioning logs that emails now have the correct format. The step is part of fixing an SSO/SCIM email mismatch on Claude Enterprise plans and Console organizations using SCIM provisioning.